**Telling MCP clients what a tool returns**

When a client needs to know the form of a tool's result, a Model Context Protocol (MCP) server declares that form as an output schema. With the TypeScript MCP SDK (version 2.0.0 or higher), the example weather server builds the declaration as a zod object. To explain what an individual field means to a reader of the schema, it chains `.describe()` onto the field:

```typescript
import * as z from "zod/v4";

z.object({
  latitude: z.number().describe("Latitude the forecast is for"),
  longitude: z.number().describe("Longitude the forecast is for"),
});
```

The finished zod object goes into the `outputSchema` field at tool registration.